**A 400 error after moving to Amazon Bedrock**

A recipe-planning app used claude-sonnet-5-5 on the Claude API, retrying refusals on another model with the token each refusal returned. After the team moved to Amazon Bedrock, its requests began failing with a 400 error. They still carried the beta `server-side-fallback-2026-07-01`.

Amazon Bedrock returns a 400 error for `server-side-fallback-2026-07-01`, and so does Claude Models on Google Cloud (Google managed). Fallback credit itself, the feature in which a refusal carries a token that a retry on a fallback model redeems, is available in beta on both platforms.

The fix is to remove that beta and send `fallback-credit-2026-07-01`, both on the request that might be refused and on the retry. It also returns the token fields on a refusal, and it adds the `usage.fallback_credit` outcome object.